**I'd like fallbacks handled on Anthropic's side rather than in my client. Which platforms do that, and is the June beta still good?**

Server-side `fallbacks` is in beta on the first-party Claude API. Amazon Bedrock, Google Cloud Vertex AI and Microsoft Foundry don't support it. Claude Platform on AWS is unconfirmed because the docs page doesn't name it, so use the SDK middleware there.

The June beta still works for one of the two forms:

- With `fallbacks` as an array, send either `server-side-fallback-2026-06-01` or `server-side-fallback-2026-07-01`.
- With `fallbacks` set to `"default"`, send `server-side-fallback-2026-07-01`.

The July beta is therefore the one that covers both forms.